Claude API prompt caching splits billing into a first request and the requests that follow it. The first request that carries a piece of context is charged at full cost. A later request that repeats the same context reads it from the cache and pays less for that cached portion, while anything outside the cached portion gets no discount. As a rough guide the cached portion is about 90% cheaper, but the price of a cache read differs by model, so that percentage does not hold exactly for every model. In the TypeScript SDK, caching is turned on with `cache_control: { type: "ephemeral" }`.